The owner of a climbing gym, who writes the gym's software on weekends, wants Claude to turn route setters' shorthand into descriptions for the members' app. She knows what a good description contains and has twenty routes to test against. What she lacks is any text to send to Claude, and advice on improving prompts seems to begin a step ahead of her.

It does begin there. Anthropic's prompt engineering guide is written for someone who already holds a first draft prompt and wants to make it better. A developer without one can generate it with the metaprompt recipe from the Claude Cookbook, offered as a prompt generator notebook at https://colab.research.google.com/github/anthropics/claude-cookbooks/blob/main/misc/metaprompt.ipynb. The result is a draft to improve. She can run it against her twenty routes and then refine it with the techniques in "Prompting best practices".